Before letting an automated assistant reach the internet, a platform lead named Hyun-woo asks a blunt question: if the approval step is slow, garbled or missing, does traffic slip out anyway? With srt-proxy, the standalone HTTP proxy of Anthropic's Sandbox Runtime, it does not. The proxy holds no policy of its own and asks a separate process, the decider, about each request, which carries a numeric id. It fails closed. A request is forwarded only when a well-formed allow verdict for that same id arrives in time. Everything else refuses it: a deny, a verdict that does not come within the proxy's 5-second wait, a malformed message or a dead decider. Hyun-woo's failure cases therefore all end in a refusal to the client, such as 503 with `X-Deny-Reason: decider_unavailable`.